The skill `data-studio-controls-date-filters` comes with Data Studio Skills - Automations.app, a Claude marketplace plugin for Google Data Studio dashboards (Data Studio was formerly Looker Studio). It designs date ranges, dropdown filters and viewer controls for Data Studio reports, with the aim that each one affects the intended charts and sources.